To turn on thinking for Claude Sonnet 4.6 from the OpenAI SDK in Python, a developer has to add a request body field that the SDK does not offer as a parameter. Anthropic's compatibility layer reads `thinking` from the body, and `extra_body` is the way to put it there:

```python
import os

from openai import OpenAI

client = OpenAI(
    api_key=os.environ.get("ANTHROPIC_API_KEY"),
    base_url="https://api.anthropic.com/v1/",
)

response = client.chat.completions.create(
    model="claude-sonnet-4-6",
    messages=[{"role": "user", "content": "Who are you?"}],
    extra_body={"thinking": {"type": "enabled", "budget_tokens": 2000}},
)
```